Marguerite, a customer-success manager, has just been added to a Slack channel for a retail client. She wants to ask Claude about the client's renewal but has no idea whether anyone hooked this channel up to HubSpot. The person who created the channel is on leave.

She doesn't need to track anyone down to find out. In Claude Tag, a user checks a channel's connections by asking Claude directly in that channel:

```text
@Claude what can you access from this channel?
```

For account and deal questions, Marguerite is looking for a Go-to-market connection, such as Salesforce, HubSpot or Gong. That one is required because it pulls the account and deal records. If it turns out to be missing, the fix belongs to an admin, who can add a connection that the channel lacks. Once it's there, she can post her renewal question.